**Q: vidIQ in Claude is research-only, isn't it? It can't help make anything?**

That belief is mistaken. The vidIQ listing in the Claude marketplace describes content-creation workflows as well as research, and its tagline begins "Research and create." According to the listing, the connector can generate titles, scripts, clips and comment-reply drafts. It can also find stock B-roll, the supplementary footage cut into a video, and it can compose and edit media and render motion graphics. For comments, the listing's wording is "comment-reply drafts," so what it describes there is the generation of draft replies.